A festival organizer is planning an outdoor event and wants to work through three weather questions with Claude: what is happening at the site today, what is expected on the weekend, and what conditions were like in the past. She would rather not gather each answer from a different place.

Vaisala Xweather, a plugin listed in the Claude marketplace on claude.com, covers all three time frames. Its listing reads, "Access real-time, forecast, and historical weather," and says that the plugin provides this weather intelligence for analysis and planning. The tool names follow the same split, for example `xweather_get_current_weather`, `xweather_get_forecast_weather` and `xweather_get_historical_lightning_strikes`.

To get it, she opens the listing at https://claude.com/marketplace/plugins/vaisala-xweather and selects the "Add to Claude" link, which opens in a new tab.